An organization that wants its policy enforced in Claude Code cloud sessions can't rely on what it deployed to employees' devices. A cloud session runs elsewhere, so neither a device's `managed-settings.json` file nor its MDM profile carries over. The delivery method that does get through is the organization's server-managed settings. Check their surface coverage, meaning which cloud sessions receive them, before assuming a particular session has the policy.